On long shifts, a delivery cyclist turns on Battery Saver, and the weather panel on her home screen seems to freeze. The panel is a custom widget made with Claude for Android, in beta on Pro, Max, and Ultra, and its refresh timing explains what she sees.

A widget usually loads new data every 15 to 60 minutes, even while the screen is off. It loads less often when the phone isn't being used. With Battery Saver on, it updates only when she taps a button on the widget or opens Claude.

When she wants current figures mid-shift with Battery Saver active, she taps one of the widget's buttons or opens the Claude app.